Late on a Thursday, a vice president at an advisory boutique learns that she needs a pitch ready for a Monday meeting. Her team has a house style and years of earlier pitches, and she does not want to start from a blank slide or from a draft that ignores how her group writes.

The "Work product" capability in Hebbia, a financial services AI platform powered by Claude, is meant for this. It generates first drafts of pitches, memos, models, reports, and decks. Those drafts follow the team's format and use the team's prior work, which are the two things she cares about. The output is described as a first draft, so it gives the vice president a starting version of the pitch in her team's format.